**The [suggested] flag in `k12-lesson-plan-creation`**

The label [suggested] marks an anchor text that Claude chose itself. The anchor text is the text an English language arts lesson is built around. The `k12-lesson-plan-creation` skill, included with Claude for Teachers, has Claude note whether the teacher specified one. If not, Claude selects a text appropriate to the grade and standard, either from training knowledge or from the lesson-materials call to the Learning Commons Knowledge Graph, and flags the selection in Section 1 as [suggested].